The SIL Open Font License 1.1 (OFL), reproduced in the THIRD_PARTY_NOTICES.md file of Anthropic's anthropics/skills repository, opens with a preamble that states three goals. The first is to stimulate worldwide development of collaborative font projects. The second is to support the font creation efforts of academic and linguistic communities. The third is to provide a free and open framework in which fonts may be shared and improved in partnership with others.